Coaches on a debate-practice platform read a log of the tips that the sparring agent receives from a second model. After a trial upgrade on a copy of the agent, the rebuttals kept coming, but the log held a placeholder where the tips used to be.

Claude Managed Agents (beta) calls that second model the advisor, and how much of its output reaches your code depends on which model it is. With some advisor models, the agent reads the full advice while the client sees only a placeholder.

The choice of advisor isn't always open, either. The agent's model and its advisor must form a valid pair, and a new agent model might pair only with an advisor of the placeholder kind. Because the coaches' log reads the advice, the team should check how consultations work before changing either model on the live agent.